The maintainer of a terminal chat client for Claude Sonnet 5.5 prints replies token by token and wants a footer noting lost reasoning. A first draft waits for the end of the stream and crashes on values outside its lookup table.

Both habits need changing. With the beta header `thinking-binding-controls-2026-08-01`, the Messages API reports dropped or failed `thinking` blocks in `input_transformations`. On a stream, the array arrives at the start, on the `message` object in `message_start`. It appears again in the final `message_delta` only after a mid-stream server-side model fallback. Later checks add new values, so skip any entry with an unknown `type` or `reason`:

```python
TYPES = {"thinking_dropped", "thinking_mismatch_allowed"}
REASONS = {"prefix_binding_mismatch", "model_binding_mismatch",
           "organization_binding_mismatch"}

def known(message):  # message from message_start
    return [e for e in message.get("input_transformations", [])
            if e["type"] in TYPES and e["reason"] in REASONS]
```